**Troubleshooting: files vanish, or a 400 appears, after a paused turn**

These entries apply to a manual tool-use loop on the Claude API that uses server-side tools and resumes responses with `stop_reason: "pause_turn"`, the stop reason of a turn that the server has not finished.

**Symptom: files that code execution wrote before the pause are missing afterward.**
Code execution runs in a container, a sandbox identified by `container.id` on the response. A resume request that omits this ID runs in a new container, and the files written before the pause are gone. Send the last `container.id` you received as the `container` parameter on the resume and on all requests that follow. This also applies to applications that use the web tools, since their dynamic filtering uses code execution.

**Symptom: the ID is sent on the first resume, yet files disappear later.**
Check whether the loop overwrites its stored ID after every response. Some later responses have no `container` at all. Keep the ID you already hold, and replace it only when a response supplies one.

**Symptom: you use Skills and are unsure how to pass the ID.**
With Skills, the parameter is an object holding both the ID and the skills list: `container={"id": <id>, "skills": [...]}`.

**Symptom: the API returns a 400 on a request made after a resume.**
Look for code that drops or replaces paused responses in `messages`. A response can start with the result of a tool call made in a previous response, and the request fails with a 400 when that call is absent. Append each paused response unchanged as its own assistant message and leave all of them in the history.